**What is `between_tools`, and does effort matter for it?**

*Saw this value in a colleague's Claude Sonnet 5.5 request and I've never met it. They also capped the effort setting, which seemed unrelated.*

The two go together. `between_tools` is the thinking type that turns off up-front thinking on Claude Sonnet 5.5 (`claude-sonnet-5-5`). When that model launched on September 28, 2026, requests had to send it in place of `"disabled"`, the value that code written for Claude Sonnet 5 would use:

```json
"thinking": {"type": "between_tools"}
```

The condition attached was effort: this setting applied at `high` effort or below. Your colleague's cap keeps the request inside that range. Any Claude Sonnet 5 code path that still sends `"disabled"` needs the same edit when it moves to Claude Sonnet 5.5.